A team planning a device or drug trial needs a regulatory route and a starting design, and Anthropic's research summary template has fields for both. On design, it asks for a study type (RCT, single-arm and so on), a recommended phase, primary endpoints drawn from similar trials and preliminary thoughts on sample size, all under Study Design Recommendations. On regulation, under FDA Regulatory Pathway, it asks for a pathway like 510(k), PMA, De Novo, IND, NDA or BLA, the reasoning behind it and the major requirements. The template belongs to the clinical-trial-protocol-skill in anthropics/life-sciences.